Having just written one long wrapper type, the developer of a fantasy football advisor goes looking for two more. Her Go agent pulls player statistics through a tool, and she is setting up the Claude API's beta edit that clears old tool results. `Trigger` needed a union wrapper, so she expects the remaining settings to follow the same pattern.

They are simpler. In the Anthropic Go SDK's `BetaClearToolUses20250919EditParam`, `Trigger` is a union (a struct whose `Of...` pointer field picks a variant), whereas `Keep` and `ClearAtLeast` are plain structs assigned directly:

```go
&anthropic.BetaClearToolUses20250919EditParam{
    Trigger:      anthropic.BetaClearToolUses20250919EditTriggerUnionParam{OfInputTokens: &anthropic.BetaInputTokensTriggerParam{Value: 30000}},
    Keep:         anthropic.BetaToolUsesKeepParam{Value: 3},
    ClearAtLeast: anthropic.BetaInputTokensClearAtLeastParam{Value: 5000},
}
```

Neither of the two plain fields uses an `Of...` field or an `&`. The edit is set as `OfClearToolUses20250919` in `ContextManagement.Edits` and needs the beta `context-management-2025-06-27` on `client.Beta.Messages.New`.